The product manager of a wedding-planning app reads a design note proposing that Claude recap each couple's months-long chat after every vendor booking. One line puzzles her: the requests must carry the string `compact-2026-09-04`. She asks the developer what it is for.

That string is a beta header. On Claude Platform, beta headers open access to experimental features and new model capabilities ahead of their inclusion in the standard API. This one enables on-demand compaction, which is in beta on select models, such as Claude Sonnet 5.5 on the Claude API. With it, the app decides when a conversation gets summarized.

After a booking, the app sends the chat to the Messages API with the header and `"compaction": {"type": "summarize"}`. Claude returns a signed `compaction` block instead of a reply. The block takes the place of the summarized messages, and requests that carry it include the header too.